To apply a Claude apps gateway policy in Claude Desktop's Code tab, Claude Code 2.1.296 provides a new key inside `managed.policies[]`. That key is `code`, and it accepts the settings that `cli` accepts. Gateway mode in Claude Desktop is switched on through the same addition, by placing `code` alongside `desktop`.